Marta runs operations at a furniture importer. On a typical morning she opens her inbox, the team chat, a shared drive and the company wiki just to answer one question about a shipment policy. She wants a single place to ask.

Enterprise Search is built for that. It is a plugin in Anthropic's knowledge-work-plugins repository on GitHub, and it searches across a company's tools (email, chat, documents and wikis) in one place, so Marta does not have to switch between apps. The plugin was designed primarily for Cowork, Anthropic's agentic desktop application, though it also works in Claude Code. Marta can use it in Cowork, and a developer on her team can use it in Claude Code. Either of them can type a question like this:

```
/enterprise-search:search what's the status of Project Aurora?
```